**Managed Agents deployments through Google Cloud: URL and auth**

*Google Cloud, Anthropic managed. Endpoint for creating a deployment? Which token?*

The host is `claude.googleapis.com`, and the path includes your project, the `global` location and your workspace ID before `/invoke/v1/deployments`. For credentials, Anthropic's example sends a bearer token printed by `gcloud auth application-default print-access-token`:

```bash
curl https://claude.googleapis.com/v1/projects/$ANTHROPIC_GOOGLE_CLOUD_PROJECT/locations/global/workspaces/$ANTHROPIC_GOOGLE_CLOUD_WORKSPACE_ID/invoke/v1/deployments \
    -H 'Content-Type: application/json' \
    -H 'anthropic-version: 2026-10-21' \
    -H 'anthropic-beta: managed-agents-2026-04-01' \
    -H "Authorization: Bearer $(gcloud auth application-default print-access-token)" \
    -d @deployment.json
```

Set `ANTHROPIC_GOOGLE_CLOUD_PROJECT` and `ANTHROPIC_GOOGLE_CLOUD_WORKSPACE_ID` first, and point `-d` at a file with your JSON body. This is the Create Deployment operation of the Managed Agents beta.